The Owner of a small property management company on a Claude Team plan has a new lease-drafting plugin. He wants three leasing agents to try it before the whole office gets it, and he can't find any way to target a subset of staff.

Team plans have no group setting; that exists only on Enterprise. Sharing from his own account serves as the pilot:

1. Make sure **User-created skills** or **Members can create plugins** is on.
2. Upload the plugin to his own account from his plugins page at claude.ai/customize/plugins/yours with **Add > Upload plugin**.
3. Share it with the three agents as specific people. Member sharing is controlled under **Policy** by **Skill sharing**, named **Members can share plugins with each other** where **Policy** is its own page.

When the pilot is done, he adds the plugin for the organization and sets its availability.